**Credential role requirements for the Claude API user profiles endpoints**

User profiles are the records that let Anthropic tell each of your end customers' traffic apart, and the credential that creates or manages them must hold a qualifying role. The list depends on who owns the credential:

| Credential owner | Accepted roles | Where the role is held |
|---|---|---|
| A person | developer, admin, owner, primary owner | the organization |
| A service account | developer, admin | the organization or the workspace |

An Admin API key isn't required.